Maintaining an application on an older Opus raises two practical questions: which thinking mode to pick, and how to get long responses. If the model is Claude Opus 4.6 on the Claude API, pick adaptive thinking, the recommended mode. For long responses, use streaming, which this model requires for large outputs within its 128K max output tokens. Its context window is 1M tokens.